**Shouldn't studying with AI be easier? Getting quizzed and hinted at by Claude takes me longer than just asking for the solution.**

The extra effort is expected. Claude Academy's AI Fluency for Students course says plainly that genuine learning with AI takes more effort than shortcuts. It argues that the harder path builds real understanding and skills, and that it leads to real capability and confidence. Those results serve you in exams, in interviews and in your career. The course draws a line between using AI to do work for you and using AI to actually learn, and being quizzed or guided by hints falls on the learning side of that line.